A library catalog assistant has an admin dropdown for how much the model reasons before it answers: "off," "automatic," and "fixed amount." Its developer needs to know what each choice should send to Claude Sonnet 5 through the Claude API.

The `thinking` field controls this, and on Claude Sonnet 5 it has three outcomes. "Automatic" maps to omitting the field, because requests without it run with adaptive thinking, the default. "Off" has to be sent explicitly:

```text
thinking: {type: "disabled"}
```

"Fixed amount" has no working equivalent. The following form, called manual extended thinking, is not supported on Claude Sonnet 5 and returns a 400 error:

```text
thinking: {type: "enabled", budget_tokens: N}
```

The developer should drop that third option and offer effort levels in its place, since adaptive thinking with the effort parameter is the replacement.